**A guest posted the wrong file in a Slack thread where Claude was working, then deleted it a minute later. That wipes it from Claude Tag, right?**

Not if the session transcript already includes it. A transcript is the record of a conversation's work that Claude Tag keeps on Anthropic's side, apart from Slack. Deleting a message or file in Slack doesn't pull it out of a transcript that has already captured it, and editing it doesn't either.

The poster being a guest changes nothing. Messages from other people in the conversation, guests included, enter the transcript just as any other message does, and Anthropic holds them as your organization's data.